**Choosing between two install locations**

Samir's packaging system can install Git for Windows either for the whole machine or in each user's profile, and the profile install is less work. He also limits reachable servers with `sshHostAllowlist` in Claude Desktop, and he wants that limit to hold.

The OpenSSH client that Claude Desktop uses for SSH remote sessions should go under Program Files where packaging allows it. Under `AppData\Local`, which Claude Desktop 4.4212.0 or later accepts, the user and any program that runs as the user can replace the client and the files that it loads. On those devices the user can get around `sshClientPath` and `sshHostAllowlist`. A replaced client also sees SSH passwords and key passphrases, saved passwords included, and everything that the session sends and receives. Samir picks the Program Files install.